A plant that wants a brief account at the top of its root-cause reports (the finding, its effect and the next step) can have one in Claude for Manufacturing without losing anything, because the complete document with all required fields still follows underneath. The setting for this is `summary-first`; the alternative is `full`, which also applies when no preference is recorded. The `root-cause-capa` skill has Claude read the choice from the Report depth line of the `## Plant context` block.